**I wanted to pull Anthropic's ZDR eligibility list today so I could start matching customers, but a teammate says we can't yet. What unlocks it, and can I do it myself?**

Your company gets the list only after it accepts the **Platform Zero Data Retention terms**. The list is one way a platform on Claude Platform can check which of its own customers are eligible for zero data retention (ZDR). Accepting takes an admin, specifically an admin of the organization that creates your user profiles. That person accepts the terms under **Programs** in the Verification Portal. Plan the timing with them: accepting too early can give ZDR to end customers who aren't eligible, so read up on separating eligible traffic first.